The spend report, Analytics API activity data, and a smart report together give a baseline of how a Claude Enterprise team works before it moves to unified Claude (chat and Claude Cowork combined). The spend report, a CSV export covering up to 90 days back, supplies spend, requests, tokens, and models. Activity data adds conversations, files uploaded, artifacts created, and connector use by day; only the Primary Owner can enable the API. A smart report run on chat shows kinds of output with spend attached. Smart reports are off by default and shouldn't inform individual performance evaluations or employment decisions.